**`${CLAUDE_PLUGIN_ROOT}` in monitor commands**

`${CLAUDE_PLUGIN_ROOT}` stands for the absolute path of a Claude Code plugin's installed version. In a plugin's monitor command, this reference and the other `${...}` path variables, `${CLAUDE_PLUGIN_DATA}` and `${CLAUDE_PROJECT_DIR}`, resolve anywhere in the `command` field. Monitors differ from hooks in one respect: Claude Code doesn't export the variables to the monitor process. The substitution inside `command` is what carries the path, and the running process has no matching entries from Claude Code in its environment.